After a round of speed experiments on a Claude API application, the person deciding what to keep needs a short account: the few findings that affect the decision, plus a clear statement of which relevant options have not been tested. A write-up can miss this from either side. It can list every item considered, including ones with no bearing on the choice, which is padding the list. It can also stay silent about gaps in the testing, which is the latency optimization failure mode called hiding what wasn't tried.